**Import as my own data and an older automatic copy**

**Import as my own** is a choice when importing a Claude Desktop export. If the automatic copy of earlier third-party sessions ran on Claude Desktop on 3P before version 5.11492.0 and is still on, version 5.11492.0 or later brings the projects and scheduled tasks of an export imported that way. The scheduled tasks arrive turned off, so turn on the ones you want. Use step 2 of the import wizard for sessions that remain missing.